`url` and `title` get different handling when the Claude API renders a `browser_state` block, the tab report in results for the browser use tool (`browser_toolset_20260801`).

- `url` is rendered verbatim. Sanitize a page-supplied URL before placing it in `tabs`.
- `title` has its double quotes and backslashes escaped by the API. Don't escape them beforehand, because a pre-escaped title reaches Claude double-escaped.

Both values originate from the page and are untrusted. The API's escaping of titles does not remove the value of truncating or dropping a suspicious title.